**One backend for booking, live status and expiring credentials**

Priya runs engineering for an online tutoring company. When a student books a lesson, her server has to set up a video call, hear about changes to that call afterward, and keep its login to Zoom from lapsing in the middle of the day. She would rather build these as one system than as three separate patches.

The Zoom plugin, a partner-built Claude plugin in the `anthropics/knowledge-work-plugins` GitHub repository, includes a reference guide for this combination. Its title is "Meeting + Webhooks + OAuth Refresh Orchestration", and it implements one solution that handles three tasks simultaneously:

1. create the meeting,
2. process webhook updates (the event notifications Zoom sends to an app),
3. refresh OAuth tokens safely.

Priya can find it at `partner-built/zoom-plugin/skills/general/references/meeting-webhooks-oauth-refresh-orchestration.md`, with TypeScript examples for the token handling, the meeting call and the webhook receiver.